Kwame, a site reliability engineer, turned on prompt logging for Claude Code so that a trainer could study how people phrase requests. His log volume then grew more than he had planned for, and he found Claude's replies in the data too.

Two variables interact here. In Claude Code's OpenTelemetry export, `OTEL_LOG_ASSISTANT_RESPONSES` governs the `response` text on `claude_code.assistant_response` events. When it is unset, `OTEL_LOG_USER_PROMPTS` controls that text instead, so enabling prompts enables responses as well. An explicit `0` keeps responses redacted while prompt logging stays on:

```bash
export OTEL_LOG_USER_PROMPTS=1
export OTEL_LOG_ASSISTANT_RESPONSES=0
```

The `response` attribute then reads `<REDACTED>`. Kwame also stops receiving `assistant_response` events that carry a `tool_use_id` (messages Claude sent with a tool), since those arrive only while response text is included.